To learn a new bucket's name, its region, and its KMS key's ARN after creating Enterprise Frontier Safeguards (beta) customer-owned storage on Amazon S3 with Terraform, read the outputs listed when the run ends with `Apply complete!`. Getting there takes an unedited setup file, the prefilled commands from the **Connect storage** dialog in the Claude Console, and supported tool versions. Those versions are 5 or 6 for the AWS provider and 1.5 or later for Terraform itself.